A high school chemistry teacher spent one weekend watching AI tutorials and expected to be good at it by Monday. His first worksheets came out mediocre, and he is ready to conclude that he lacks the knack. The Claude Academy course "AI Fluency: Framework and Foundations" sets a different expectation: AI fluency develops through intentional practice of four core competencies, not through overnight mastery. Those competencies, the 4Ds, are Delegation (choosing what work to do with AI), Description (communicating with it effectively), Discernment (evaluating its outputs and behaviors), and Diligence (collaborating responsibly). The course treats each interaction with AI as an opportunity to refine these skills. He can therefore use each new worksheet as deliberate practice, for example by stating his request more clearly and evaluating the result more critically than last time.